Automating the work that follows a meeting, and getting value from MeetGeek outside its native interface, are two benefits that a Claude marketplace listing claims for teams. The listing ties them to a server that opens up core features of the meeting assistant, such as recording uploads, team-level views, insights, highlights, summaries, full transcripts, detailed metadata and meeting management. The server it describes is the MeetGeek MCP Server.